A tax preparer needs a client's crypto transactions for the first three months of 2025 and nothing outside them. In TRES Finance, reports whose `entitiesType` (their category in the report catalog) is LEDGER or AUDIT_LOG take a date range through two parameters, `timestamp_Gte` for the start and `timestamp_Lte` for the end, both in ISO 8601.

The `tres-report-create` skill in the TRES Finance plugin for Claude Code maps "Q1 2025" this way:

```json
{
  "timestamp_Gte": "2025-01-01T00:00:00Z",
  "timestamp_Lte": "2025-03-31T23:59:59Z"
}
```

A request for "2025" becomes Gte `2025-01-01T00:00:00Z` and Lte `2025-12-31T23:59:59Z`. The preparer's Transaction Ledger is a LEDGER report, so it takes this pair. In the GraphQL query both variables must be declared as `DateTime`, not `String`. If a required range is not given, the skill tells Claude to ask.